A podcast-outline tool lets hosts reorder earlier turns of a chat. Its developer wrote one helper that attaches beta values as an HTTP header, which served the Vertex AI build, and she is now porting the tool to Amazon Bedrock's InvokeModel API.

The tool relies on thinking block-binding controls (`thinking.block_binding` and `input_transformations`). Their beta, `thinking-binding-controls-2026-08-01`, keeps the same name on Bedrock and Vertex AI, but its placement varies. Vertex AI and Claude in Amazon Bedrock take it in the `anthropic-beta` header:

```
anthropic-beta: thinking-binding-controls-2026-08-01
```

Bedrock InvokeModel takes it in the `anthropic_beta` body field:

```json
{
  "anthropic_beta": ["thinking-binding-controls-2026-08-01"]
}
```

Her helper needs a branch for InvokeModel that writes the value into the request body. Wherever the header is rejected, strip-and-retry is the approach to use.